**Q: Beginner question: in Claude Managed Agents with async tools, where does a tool's result end up? Straight back with the agent?**

Not directly. With async tools (beta), the agent writes short scripts that call its tools, and the result of a call is delivered to the script that made it. The agent then reads what the script outputs.

Picture a tool that runs for minutes. The agent starts a script, and the script calls the tool and waits. Because the script is doing the waiting, the conversation continues: your app sends another message and the agent replies. Later the tool returns its result to the script, the script gives its output to the agent, and the agent answers your app.